**Three Python statements that put Claude request spans on your console**

Local span output from the Anthropic Python SDK takes three statements of OpenTelemetry setup: create a provider, give it a processor that wraps a console exporter, and register it. They go before the first Claude request that you want to see printed. If your application doesn't use the OpenTelemetry SDK yet, `pip install opentelemetry-sdk` adds it.

```python
from opentelemetry import trace
from opentelemetry.sdk.trace import TracerProvider
from opentelemetry.sdk.trace.export import ConsoleSpanExporter, SimpleSpanProcessor

provider = TracerProvider()                                              # create
provider.add_span_processor(SimpleSpanProcessor(ConsoleSpanExporter()))  # attach
trace.set_tracer_provider(provider)                                      # register
```

A `client = Anthropic()` then sends its spans to this registered `TracerProvider`.